Agent Proxy performs the token exchange for a Claude Tag authorization server connection. In that exchange, a short-lived identity token naming your organization and the agent goes to an OAuth 2.0 authorization server you run, and an access token comes back. Agent Proxy operates outside Claude's sandbox, so Claude can't carry out the exchange itself. Agent Proxy also attaches the resulting access token as an `Authorization: Bearer` header on Claude's requests to the connection's allowed hosts, and holds each token only until it expires.